A film distributor tells the maker of a subtitle-cleanup service: "We already have a Claude organization, so charge our jobs there." The jobs run for weeks without anyone signed in, so the service also has to renew its access unattended.

Claude Platform OAuth covers this with two scopes. `billing:attribution` creates a connection that lets the app bill the customer's Claude organization for the Claude API requests that the customer directs it to make. `offline_access` adds a refresh token. The pushed authorization request sends them as one value:

```
scope=billing:attribution offline_access
```

`billing:attribution` can also be sent alone, which yields no refresh token. The reverse isn't allowed: on a billing connection, `offline_access` goes only together with `billing:attribution`. Claude Platform OAuth is a Beta Service, so endpoints, parameters, and behavior can change, and it might not be suitable for production use.